**Q: If I choose just one side in the commercial-legal cold-start interview, how does the playbook end up structured in the profile?**

The Commercial Counsel plugin's cold-start-interview skill (anthropics/claude-for-legal) records `**Active side:** sales` or `**Active side:** purchasing` at the top of the `## Playbook` section. Your answers from Part 2, the playbook questions, go under `### Sales-side playbook` or `### Purchasing-side playbook`, whichever matches. The other subsection keeps its pointer:

```
*[Not configured — run /commercial-legal:cold-start-interview --side <side> to build it]*
```

The questions themselves are phrased in the chosen side's voice. On the sales side, where your company is the vendor, an example is "what's the cap we offer". On the purchasing side, where it is the customer, it is "what's the cap we accept from vendors."